**Q: I assume the agent in the claude-quickstarts Sentry autofix project opens the GitHub pull request itself once it has pushed its fix?**

No, the host server opens it. The agent in the Claude Managed Agents session only asks, by calling a custom tool named `open_pull_request`. That request reaches the host as an `agent.custom_tool_use` event carrying `branch`, `title` and `body`. The host then calls the GitHub REST API with its own token. It chooses the repository and the base branch, and it writes the line that names the Sentry issue, such as `Fixes SHOP-1A`. Finally it answers the agent with a `user.custom_tool_result` event that contains either the pull request URL or an error.